# Which EFS tasks belong to the API rather than the Claude Console

A platform that offers Enterprise Frontier Safeguards (EFS) to its customers works in two places: the Claude Console and the API. Several tasks that seem to be missing from the Console are meant to be done through the API.

**Getting the eligibility list.** The Console offers no download for the EFS eligibility list, so the list is fetched with the API. A platform that can't use the API asks its Anthropic account team for the list and for each new version. The team sends each one as a CSV file along with that version's ID.

**Recording a list match.** When the **Eligibility list version** control is absent, the Console can't record that a customer matched the list. A customer found on the list is then marked as eligible with the API. A different case is a control that is present but doesn't offer the version that was matched against. Here the platform first matches the customer against the newest eligibility list.

**Creating a user profile.** If **Add user profile** doesn't appear, the customer's user profile is created with the API.

**Attaching storage.** Anthropic refuses to attach a bucket or key to a workspace while Anthropic Human Review is still on. The Admin API resolves this: a single request sets both storage fields, attaching the bucket and turning off Human Review together.

Before troubleshooting any of these tasks, confirm that the client SDK or the `ant` CLI is at its latest version. The samples for the eligibility list and for marking customers need it.